The import job at a craft brewery's head office crashes whenever it tries to link a security sign-off to an employee profile, because the person is sometimes missing. It reads the Security posture results from Claude Platform's Compliance API, where each shown `attestation` (a sign-off on a control) names its author in `attested_by`:

```json
"attested_by": {
  "type": "user_actor",
  "user_id": "user_01WxYzAbCdEfGhJkMnPqRsTu"
}
```

`type` is always `user_actor`, and `user_id` starts with `user_`. The whole object is `null` in three cases: the Compliance Access Key holds neither `read:compliance_user_data` nor `read:org_audit`; the person's account has been deleted or is being deleted; or the endpoint does not return who attested for that organization. If every author is missing, the key's scopes are worth checking first. Even with a suitable scope, the job needs a branch for `null`, since the other two cases remain.